Working out one's own view before consulting an AI has two benefits: it surfaces things the AI can't see, and it makes the person a better judge of the AI's answer. The advice applies to tasks where the thinking itself is the point, and in those tasks the AI comes in second. It is a key takeaway of the lesson on deciding roles in Claude Academy's AI Fluency for Scientists (beta) course.